A newspaper's IT technician holds the admin role in the paper's Claude Enterprise organization. A reporter at a newly opened bureau is blocked from Claude and asks him to add the bureau's network, but he can't make the edit.

His role is the reason. In a Claude Enterprise organization, admins can't change the IP allowlist, the beta setting that limits access to listed IP ranges. Only owners and primary owners can, and that stays true during lockout recovery: the person to ask for help, or the person who fixes the list remotely, must be an owner or primary owner.

The technician should pass the bureau's public address to one of them, who adds it in claude.ai on the **Organization and access** page under **Organization settings** with **Add IP range**, then clicks **Save** and confirms.